Three wishes sit on the backlog of a grant-writing agent for small theatres: clear stale tool calls during long drafts, set a token allowance for each job, and give Claude an advisor to consult. So far the C# code uses only `client.Messages.Create`, and the developer wonders whether it can stay that way.

It cannot, because all three matching Claude API features are beta in the C# SDK. Context editing, task budgets and the advisor tool are called through `client.Beta.Messages.*`, using types from `Anthropic.Models.Beta.Messages`.

The advisor tool's type is `BetaAdvisorTool20260301`. A task budget is a `BetaOutputConfig` with `TaskBudget = new BetaTokenTaskBudget { ... }`. Context editing is configured with `BetaContextManagementConfig` and takes the flag `context-management-2025-06-27` in `Betas`. Since the beta and non-beta namespaces each define a `MessageCreateParams`, the developer switches to the beta one along with the client path.